"Clean up the billing module," a developer tells Claude Code, and is then puzzled by the changes. Down the hall, an operations coordinator gives Claude Cowork an equally loose request for "something on vendors" and gets a report she can't use.

Both are missing the same habit. According to Anthropic's AI Fluency Index, the signature move (the gateway behavior that most reliably lifts other fluency skills) in Claude Code and Claude Cowork is clarifying the goal: stating clearly what you want before Claude starts working. Users who do this also specify format more often, set interaction style more deliberately and break down tasks more effectively.

The developer should name the outcome he wants before the run begins, and the coordinator should write a brief naming what she needs. Training for either product that skips goal clarity produces users who hand off vague requests and get output that misses the mark.